How does a script confirm that a person was really taken out? A developer at a translation bureau is writing a Python job that drops linguists from Claude Enterprise (claude.ai) when their contracts end, and wants to log each result without re-reading the member list.

The Claude Admin API's removal response carries that confirmation. The Python SDK call, made with an Enterprise Admin API key holding `write:members`, is:

```python
client = anthropic.Anthropic()

removed_user = client.organization.users.remove("user_01AbCdEfGhIjKlMnOpQrSt")

print(f"id: {removed_user.id}")
```

The API responds with a deletion record naming the removed ID:

```json
{
  "type": "user_deleted",
  "id": "user_01AbCdEfGhIjKlMnOpQrSt"
}
```

Members with administrative roles can't be removed this way, and removals return 400 when the identity provider manages membership (SCIM).